**How to Choose Scopes for a Zoom Contact Center Setup Tool**

These steps use the granular OAuth scopes reference in the partner-built Zoom plugin for Claude to find the scopes (OAuth permission strings) for a tool that manages regions, roles and skills.

1. **Start with regions.** Create a region takes `contact_center:write:region:admin`, Get a region takes `contact_center:read:region:admin`, Delete a region takes `contact_center:delete:region:admin`, and List regions takes `contact_center:read:list_regions:admin`. Note the entry for Update a region, which the reference spells `contact_center:udpate:region:admin`, with "udpate" in place of "update".

2. **Add region users if the tool assigns people.** Those endpoints have their own scopes: `contact_center:write:region_user:admin` for Assign users to a region and `contact_center:read:list_region_users:admin` for List a region's users.

3. **Cover roles.** A single scope, `contact_center:write:role:admin`, is listed for creating a role and for duplicating one. Removal works the same way, with `contact_center:delete:role:admin` listed for Delete a role and for Delete role privileges. Get a role uses `contact_center:read:role:admin`, Update a role uses `contact_center:update:role:admin`, and List roles uses `contact_center:read:list_roles:admin`.

4. **Finish with skills and skill categories.** The reference treats them as two resources, `skill` and `skill_category`, each with read, write, update and delete `:admin` scopes. Creating one of each involves these two:

```
contact_center:write:skill_category:admin
contact_center:write:skill:admin
```

5. **Check every list call.** In these three groups, list endpoints have scopes distinct from the get endpoints. The Skills group has three: `contact_center:read:list_skills:admin`, `contact_center:read:list_skill_categories:admin` and, for List users of a skill, `contact_center:read:list_skill_users:admin`.